Someone who wants to monitor, debug or optimize a Plaid integration can find a plugin for those three tasks in the Claude marketplace, the part of claude.com that lists plugins. That plugin is named Plaid Developer Tools. The tagline on its marketplace page names the three activities in the order monitor, debug, optimize, and applies all of them to the user's own Plaid integration.